A homework-help app shows a spinner while its tutor agent works, then the reply, then an input box again. The developer needs signals for those three screen states. With Claude Managed Agents (beta header `managed-agents-2026-04-01`), the server-sent event stream at `/v1/sessions/$SESSION_ID/events/stream` supplies them. An example stream runs in this order:

```
event: session.status_running
data: {"type":"session.status_running","id":"sevt_...","processed_at":"..."}

event: agent.message
data: {"type":"agent.message","id":"sevt_...","content":[{"type":"text","text":"I'll review..."}],"processed_at":"..."}

event: session.status_idle
data: {"type":"session.status_idle","id":"sevt_...","stop_reason":{"type":"end_turn"},"processed_at":"..."}
```

The app can start the spinner on `session.status_running` and display the text blocks from the `content` array of `agent.message`. On `session.status_idle` it reads `stop_reason`, which is an object with a `type` field, here `end_turn`. A session reporting `requires_action` is a different case: the agent is not finished and is waiting on the app.